**Per-session container or VM for the browser toolset**

A per-session container or VM is the recommended home for a browser driven by the beta browser toolset in the Claude Python and TypeScript SDKs. Each session gets a dedicated one with minimal privileges. Inside it, the browser runs as a non-root user, and the root filesystem is read-only where the browser allows that. The code that calls the Claude API stays outside, because it holds both your API key and the conversation.